**Q: I've already wired one remote MCP server into Claude. The setup should be identical for the next one, right? I was hoping Anthropic had a single universal recipe.**

Don't count on it being identical. Connection instructions for remote MCP servers are specific to each server, and they come from the company that deployed it. What stays constant is the Claude API feature you use, the MCP connector, and the general outline: read the server's documentation, get the necessary authentication credentials, and follow its instructions. For the details of your second server, go to that company's documentation rather than copying what worked for the first one.